One Anthropic Go SDK client can serve many conversations, each with its own ID for OpenTelemetry tracing. To label an individual Messages request, pass the ID along with that request as a request option after `params`. In the example, the conversation ID is `conv_42`, and the option that carries it is `option.WithOpenTelemetryConversationID`:

```go
message, err := client.Messages.New(
    ctx,
    params,
    option.WithOpenTelemetryConversationID("conv_42"),
)
```